**Q: Steps for EFS storage on Google Cloud Storage? Console vs. API?**

Customer-owned storage on Google Cloud Storage for Enterprise Frontier Safeguards (EFS, in beta) has three parts:

1. Check your Google Cloud organization policies.
2. Create and test the bucket.
3. Use the bucket in a workspace.

There are two ways to set up the bucket. In the Claude Console path, you create the bucket with Terraform and connect it in the Console. In the Admin API path, you register the bucket with the Admin API, create it with a Terraform file from the Claude Console, and activate it with the Admin API. Terraform is involved either way, and the API path still needs the Console for the file.